Picking out the threads that a workflow run created in a Claude Managed Agents (beta) session comes down to one field on each listed thread. If it is empty (`null`; Python shows `None`), the thread is not part of a run, and that includes the primary thread. If it is set, the thread is a run's thread. Look for `WorkflowRunID` in C# and Go, `workflowRunID` in PHP, `workflowRunId` in Java, and otherwise `workflow_run_id`.